**Q: Can I just tell rejected applicants we picked someone more experienced? Everyone says it.**

Only if that is what happened. The hiring-screener skill in Anthropic's Small Business plugin warns against inventing a reason, and it uses "We went with someone with more experience" as its example. When untrue, the line is a lie the candidate may be able to check, and the kind that circulates.

The skill does favor a true, specific reason when it is genuinely useful and factual, such as a missing certification:

```
For what it's worth: the 608 Universal is the piece that ruled it out for
this role. If you get it, send me a note — we hire a couple of times a year.
```

It describes that wording as honest and actionable, and says it keeps a good person available.